After a test call, an IT technician at an architecture firm cannot find the video that the firm's new Windows recording app was supposed to save. He also wants the app to locate the file by itself next time.

Zoom Meeting SDK local recordings on Windows go to the user's Zoom recordings folder. The local-recording guide in the partner-built Zoom plugin (Anthropic's knowledge-work-plugins repository) gives the default as `%USERPROFILE%\Documents\Zoom\`, with a meeting subfolder of the form `Meeting ID - Date/`. That is where the technician should look first.

The app has no need to assemble the path from those parts, since the exact path is provided in `onRecording2MP4Done()`, the callback for completed MP4 conversion:

```cpp
virtual void onRecording2MP4Done(
    bool bsuccess,
    int iResult,
    const zchar_t* szPath
) override;
```

This callback requires `EnableLocalRecordingConvertProgressBarDialog(false)` before the meeting starts.